A procurement specialist at a payer is clearing a new claims-screening tool and asks whether the procedure codes it reads come with licensing conditions.

They do. CPT codes and descriptions are copyright of the American Medical Association (AMA), and CPT is a registered trademark of the AMA. Using CPT in the fraud-detection skill from the anthropics/healthcare repository requires a valid AMA CPT license. Payers processing claims typically hold one, so the specialist's task is to confirm that the organization does.

The NCCI, PFS (Physician Fee Schedule) and MCD (Medicare Coverage Database) datasets that the tool ingests carry the AMA's standard license notice, which can be read in the header of any fetched NCCI file. The tool does not redistribute CPT content. It reads the files that the user fetches under the user's own license.